On the train home, a backend developer named Min-jun works out how to fix a bug that stumped him all afternoon. The project and its files live on his own machine, and all he has with him is his phone.

Remote Control on the Claude mobile app is meant for kicking off a coding task from a phone. It sends tasks from the phone to the Claude Code CLI, the command-line version of Claude Code, and gives access to the user's local dev environment or files.

Min-jun uses Remote Control on mobile to send the task, and it goes to the Claude Code CLI with his local setup in reach. Claude Code is available on the Pro, Max, Ultra, Team, and Enterprise plans.